The Model plan is an output of the feasibility step in Anthropic's Claude Code Migration Kit, and it makes model selection an explicit human gate decision. It was added after Run 2 (C → Rust, 2026-06-11), in which model selection silently defaulted for every agent. Run 3, on the same date, repeated the pattern: all subagents ran on the mid-tier model, again as an untriggered default. The kit's RUN-NOTES.md calls that second consecutive occurrence "exactly why the Model plan gate now exists."